`unmapped` is the destination for any field of an Anthropic Compliance API Security posture activity that has no matching attribute in the Open Cybersecurity Schema Framework (OCSF) 1.6.0. Each field keeps its Activity Feed name there, and the rule extends to fields that your handler does not recognize. A separate rule covers missing data: when a field is absent or `null`, omit the OCSF attribute. A sample from an `attested` event:

```json
{
  "unmapped": {
    "action": "attested",
    "actor": { "type": "user_actor" },
    "organization_id": "org_01JuY4bkwkH1x4PodBJaWmh2"
  }
}
```